Five default options are available when Claude offers a lawyer next steps after reviewing a product launch: draft the X, escalate, get more facts, watch and wait, or something else. They are not fixed, and Claude is expected to adapt them to what the particular review produced. These branches make up the next-steps decision tree that closes `launch-review`, a skill in the product-legal plugin of Anthropic's claude-for-legal GitHub repository.